**Our OIDC provider lives on an internal network. Doesn't Claude's Workload Identity Federation require a public discovery endpoint to get its signing keys?**

Discovery is only one of three options. When you register the provider as a federation issuer through the Claude Admin API, the `jwks` field controls how Anthropic obtains the signing keys. For a provider that isn't reachable from the public internet, upload the key set yourself with `{"type": "inline", "keys": [...]}`.

The other two values fit different setups. Choose `{"type": "discovery"}` if the provider serves `/.well-known/openid-configuration` at the issuer URL, as in a GitHub Actions registration. Choose `{"type": "explicit_url", "url": "..."}` when you want to point directly at a JWKS endpoint. In the Python SDK, you pass the chosen value as the `jwks` argument of `client.organization.federation.issuers.create`.